**The SDK Upgrade Workflow in the Zoom Plugin for Claude**

The partner-built Zoom plugin in the anthropics/knowledge-work-plugins GitHub repository is a Claude plugin for planning, building and debugging Zoom integrations. Among its reference files is `skills/general/references/sdk-upgrade-workflow.md`, titled "SDK Upgrade Workflow (Changelog + RSS)". It sets out a reusable process for moving a Zoom SDK integration from a customer's older version to the latest one with low regression risk.

The workflow lists three situations in which it applies. The customer is multiple versions behind, breaking changes may exist between the current and latest versions, or someone needs a defensible plan that accounts for the upgrade version by version.

The process uses three terms of its own. A *lane* is one exact combination of product and platform. The *release ledger* is the ordered record of releases between the starting version and the target. A *hop* is one stage of the upgrade, from one version to a later one. With those terms, the eight steps run in this order:

1. Scope the upgrade lane.
2. Locate the platform-specific RSS feed.
3. Build the release ledger.
4. Plan upgrade hops.
5. Extract required actions per hop.
6. Apply compatibility guards.
7. Validate each hop before continuing.
8. Produce the final upgrade package.

Three operating rules accompany the steps. The latest release notes are never assumed to be sufficient by themselves. The intermediate releases between the customer's version and the target are always processed. For production upgrades, the smallest-risk path is preferred over the fastest path.